**Checking that the bigger window really works**

Ruben has just changed his publishing house's Claude Desktop configuration so that a model behind its LLM gateway can use 1M tokens. He typed a quick greeting, got a reply, and is tempted to call the job finished.

A short exchange doesn't exercise the larger context window. To verify the setup:

1. Start a new session that uses the 1M window.
2. Confirm in the gateway's logs that requests above 200K input tokens succeed.
3. If the setup uses `supports1m` or marks the model as supporting 1M tokens in the gateway's model list, also confirm that requests carry `context-1m-2025-08-07` in the `anthropic-beta` header.

The header check catches one fallback. If the gateway answered with a `400` whose message names that value, the session resent the request without it and now assumes a 200K-token window.